Reviewing PHP code that passes extra values to the Claude API through the Anthropic PHP SDK, check two things. First, look for a query parameter supplied twice, once as a documented parameter and once in the `extraQueryParams` request option, and keep only one of them. Second, look for an `anthropic-beta` header added by hand through the `extraHeaders` request option. Betas have their own channel in this SDK, so move them to a beta method and pass them in its `betas` parameter.